# Troubleshooting files and @ mentions with managed MCP servers (Claude Desktop on 3P)

Managed MCP servers are the connectors that an administrator lists in `managedMcpServers`.

## Typing @ doesn't offer Google Drive or Box files

Picking a file from one's own Google Drive or Box with @ in a chat or a task needs all of the following:

* Claude Desktop 20.12914.0 or later.
* `mcpFileMentionsEnabled` set to `true`. It is off by default. The Enterprise Admin Console calls it **Let members add files with @**, and it has no effect there in a HIPAA-ready organization.
* An entry for each service: Box's own server, or Google's Drive server, which may sit behind your gateway.

Before you enable it, note that the text typed after @ reaches Google Drive or Box before the user sends the message.

## The key is on, but no file is listed

Two settings empty the list. One is `mcpPersistentAlwaysAllowEnabled` set to `false`. The other is a `toolPolicy` on the server's entry that sets its search tool to `ask` or `blocked`.

## Claude Desktop refuses a file's host

A server may keep its files at an `https` address on a different host. Open `main.log` in the logs directory, where Claude Desktop 19.56994.0 or later names the refused host, and add its full name to the egress allowlist. Claude's shell commands and Web Fetch can reach the host afterward as well.

## Uploads or downloads fail in one kind of session

`mcpFileUploadsEnabled` and `mcpFileDownloadsEnabled` need 19.28495.1 or later and start out off. They don't work in Code sessions on an SSH host or in a HIPAA-ready organization on the Enterprise Admin Console. For Code sessions in WSL, update to 20.24353.0 or later.